Every nightly forecast job at a weather-data company already runs as a Kubernetes pod. The platform engineer wants a Claude agent's shell commands to execute in that cluster too, and has begun hand-writing manifests for the purpose.

The hand-written setup can give way to a Helm chart. Claude Managed Agents offers self-hosted sandboxes, in beta, which run an agent's tool calls on infrastructure you control while Anthropic continues to run the agent. For Kubernetes, Anthropic's documentation directs you to a Helm chart, described under "Run sandboxes on Kubernetes." The chart is also one of the ways to launch one sandbox per session, alongside a spawn script and the SDK poller.

Sessions then target a `self_hosted` environment, where they wait as work items until a worker claims them. Requests need the beta header `managed-agents-2026-04-01`.